Exactly one of three leaf workers is given the `Write` tool in Anthropic's template for building financial models as files. Its inputs arrive from trusted MCP (Model Context Protocol) connectors, so the reason for separating the workers is to isolate the artifact and verify it again. This task-decomposition split, across the subordinate workers `data-puller`, `builder` and `auditor`, is the design of the Model Builder managed-agent template in anthropics/financial-services.